**Q: I assumed my Gmail and Slack connections only worked when typing. Can Claude check them while I'm talking to it?**

They work in voice too. In voice mode, Claude can search the web and use tools you have connected, including Gmail, Google Calendar, Google Docs, and Slack. You could ask it to catch you up on email, look at your calendar before a meeting, or summarize a thread.

Connected tools behave as they do in text chat and obey your plan's rules: Free allows one connected tool, while paid plans allow more. Two caveats apply. Some results can't be displayed on screen in voice mode, and calling several tools at once may add a brief delay.